`{"type": "agent", "id": test_writer.id, "version": 4}` is a pinned roster entry (Python) for a Claude Managed Agents coordinator (beta): it fixes the test writer at version 4 in `subagents.predefined_agents`, the list of agents the coordinator delegates to. Dropping `version` from the object still pins, but to whichever version is latest when the coordinator is saved. The string shorthand, a bare ID such as `"agent_abc123"`, references the latest version of the stored agent.